The same number of tool calls can keep or lose a prompt cache hit depending on how they are issued. Made in parallel, the calls form one run of `tool_use` blocks and one run of `tool_result` blocks, which the Claude API counts as one position each. Made one after another in a long loop, they keep adding positions, as large numbers of text or image blocks also do. Past 20 positions the `cache_control` breakpoint no longer finds the earlier entry, an unreported miss caused by the 20-block lookback window.